Lucía, a freelance data journalist, picked background scenes for several story projects and gave a few sessions their own. She wants to know what is remembered and for how long.

Anthropic's Theme examples plugin for the Claude Code desktop window stores three things. The name of the chosen theme is stored per project, under the project folder's path. For a session in a linked git worktree, that path is the matching folder in the repository's main working tree.

A session with a choice of its own has the theme's name stored under the session's id, and the plugin keeps that for the 200 sessions that chose last. Lucía's oldest per-session choices therefore last only while they are among those 200.

Finally, if she runs `/fireworks auto off` to turn off the show that goes off when Claude says "merged", the plugin stores that too.